A private registry can serve a Claude Enterprise MCP tunnel release once that release has been verified. The order is fixed: cosign checks the Helm chart, the `tunnel-gateway` image and the `tunnel-client` image, all three are reported as `Verified`, and the release is then copied to the private registry. A release that passes is deployed by the digests that were verified. One with fewer than three `Verified` results isn't deployed.